**My Claude API call to Claude Mythos 5.2 returns a 404. I thought retention problems always showed up as a 400, so can I rule that out?**

You can't. Claude Mythos 5.2, 5.1 and 5 require 30-day data retention unless your organization qualifies to use them with zero data retention. For these models, an unmet retention requirement produces a 404 `not_found_error` instead of the 400 `invalid_request_error` that Claude Fable 5.2 or Claude Opus 5.6 would return. The 404 is ambiguous, because it can also mean you don't have access to the model. Ask your Anthropic account team to confirm your access first, and turn on retention only after that.